`starting_at` and `ending_at` set the range of a usage query in the Usage and Cost Analytics API (beta). This Python SDK call covers the first week of September 2026:

```python
import anthropic

client = anthropic.Anthropic()

rows = client.beta.organization.analytics.usage.list(
    starting_at="2026-09-01T00:00:00Z",
    ending_at="2026-09-08T00:00:00Z",
    time_bucket_width="1d",
    group_by=["model"],
    limit=10,
)

for row in rows:
    print(f"{row.starting_at} {row.group.model}: {row.usage.total_tokens}")
```

Daily buckets plus grouping by model produce one row for each model and day that has usage, with the largest `total_tokens` first.